**Math figures have to be precise. How does k12-check-for-understanding handle them on slides, and what about alt text? I'd worry that a description could give the answer away.**

For slide decks, Anthropic's k12-check-for-understanding skill tells Claude to draw any figure that has to be exact with a short Python script, using matplotlib or plain SVG. The figure then gets alt text, the written description that stands in for the image, under the same rule that applies to a figure's `<desc>` element. That rule addresses the worry directly: the text should give "enough to work the item, never the item's work done." A student relying on the description gets the information needed to attempt the problem, but the description must not carry out the reasoning the item is testing.